The field `error.details.error_code` carries the specific code when Anthropic refuses a request for lack of approval in a Claude Platform workspace that has Enterprise Frontier Safeguards (EFS) turned on. The response itself is a 400 error. The field then holds one of three values:

* `storage_not_approved`
* `human_review_exemption_not_approved`
* `access_transparency_not_approved`

A platform that offers EFS to its customers reads this field to tell which of the three it received.